**How `codeSessionRetentionIncludeSshAndWsl` treats running work**

With `codeSessionRetentionIncludeSshAndWsl` on (Claude Desktop on 3P, since version 18.19841.0, with `codeSessionRetentionDays` set), the app handles a connected host by first ending Claude Code that is idle as far as it can tell, including work it cannot see. Work the app knows about, such as background commands or queued messages, postpones the deletion, as does failing to end Claude Code. The delay usually runs to the retention period plus 37 days. After that the work is stopped or lost, although Claude Code may still run.